`tres-wallets-upload`, the wallet upload skill of the TRES Finance plugin for Claude Code, asks Claude to catch two problems beyond plain address format. The first is an obvious mismatch between network and address, for instance a `0x...` address listed on SOLANA or a Bitcoin address listed on ETHEREUM; these are flagged. The second is a duplicate inside the batch: when two rows share the same `(identifier, parentPlatform)` pair, meaning the same address on the same network, both rows are marked as errors.